**Spend cap overshoot in Linked billing**

A Linked billing spend cap limits what an app can bill a customer each month, but the month's total can finish above it. Linked billing is the Claude Platform beta feature that charges an app's Claude API requests to a customer's organization. The request that crosses the cap is still served, and requests that are already running finish. The more requests run at once, the further the total can exceed the cap.